**Q: Claude Haiku 4.5's remaining-token count: text only, or images too?**

Images count too. Context awareness, available only on Claude Haiku 4.5 and Claude Sonnet 4.5, lets the model follow how much of its 200k-token context window is left, and the budgets that the Claude API reports include image tokens. That covers the total in the system prompt and the update after each tool call:

```xml
<budget:token_budget>200000</budget:token_budget>
<system_warning>Token usage: 35000/200000; 165000 remaining</system_warning>
```

If an agent on Claude Haiku 4.5 handles screenshots, the tokens for those screenshots are part of the usage figure it sees. The API adds both tags itself. Claude Sonnet 4.5 is retired on Anthropic-operated platforms, and partner-operated platforms decide their own retirement dates.